A security engineer wrote permission rules and hooks into his organization's Claude Code server-managed settings. An accountant at the firm starts a chat in the Claude tab of Claude Desktop on 3P, and he notices that none of his hooks ran, though the app appears to have requested the settings.

That behavior is expected. On Claude Desktop 20.24353.0 or later, deployed on 3P with the Claude API as inference provider (`inferenceProvider` set to `anthropic`), beginning a task or chat in the Claude tab can cause the app to ask Anthropic for those server-managed settings. The permission rules and hooks inside them, however, do not apply to tasks and chats. He shouldn't count on them to restrict what happens in the Claude tab. Once the app has the settings, new tasks and chats do follow some `env` variables that reduce Claude Code's telemetry to Anthropic.